A freight broker reviews a routine her assistant drafted for Claude. It pauses nine times, and each pause asks the same vague question. She can't tell what she would be agreeing to.

The skill authoring reference in Anthropic's Small Business plugin addresses both problems with these pauses, which it calls approval gates. A gate must state what will happen before it asks:

```
Good: 6 chase emails, one per carrier, totaling USD 2,340 in discrepancies,
      from your address. Send them?

Bad:  Ready to proceed?
```

The bad version asks the owner to approve something they can't see. The reference calls that a rubber stamp and not consent, and says that the first time it goes wrong the owner stops trusting every gate in the plugin. On quantity, it considers three to five gates in a skill healthy and says nine makes the skill worse than doing the task by hand.